**Git settings that can launch programs from a hook**

A checkout's git settings can name a program that certain git features start, and Claude Code's Bash sandbox doesn't cover hooks, which run outside it. Operators of self-hosted environments, the Team and Enterprise public beta that runs cloud sessions on your own infrastructure, therefore need to isolate sessions through deployment hardening instead of relying only on the sandbox. The current version of the reference Stop hook, `stop-hook-nudge.sh`, reduces the exposure by skipping some of those git features in its calls, but the protection is partial because other such features remain.